# Design note: a history normalizer for Claude Messages API async tool calls

**Purpose.** Our service needs a routine that rewrites a conversation so that each tool call has a single final result. The conversation may contain running results (`tool_result` blocks with `status: "running"`) and late results (further results for the same call).

**When it runs.** One case is work headed for batch processing, which doesn't support async tools. A batched request carrying the wait tool or a `status` field on a `tool_result` finishes as `errored`, with no 400, so requests that still use async tools are sent outside a batch. The routine also serves error fixes that call for ordinary calls. A related constraint to validate is that running and late results are permitted only when the called tool is a custom tool defined in the request. Anything else draws a 400.

**Precondition.** No call may still be running. The caller waits for the final result or ends the call.

**Transformations.**

* The first result of each async call becomes one final result with the output that Claude should retain, without any wording that the call is running.
* Late results are deleted, and so are `user` messages left with no content.
* If a response from Claude ends up last in `messages`, a `user` message is added behind it.
* When the wait tool is dropped from `tools`, the `tool_addition` and `tool_removal` blocks that refer to it are dropped too. Old wait calls and their results need no cleanup.

**Costs.** The prompt cache is invalid from the earliest edited message onward, or from the beginning if the wait tool is removed. With thinking blocks in responses, the prefix check can fail.